**I heard the auxi plugin for Claude only flags brand problems in a deck and I'd have to correct them by hand. Is that right?**

No, it goes further than flagging. With the auxi plugin from the Claude marketplace, Claude can check a PowerPoint deck against your organization's brand guidelines and also fix fonts and colors that are off-brand. The work happens in the presentation you have open, because Claude connects to it through the auxi add-in. For this to function, you need an active auxi license and Microsoft PowerPoint with that add-in installed, running and signed in. Fonts and colors are the two kinds of brand fix that the auxi listing names.